**Q: How do I tell whether the scoring step itself is noisy in an eval of a Claude API app? It's a model-based grader.**

Freeze one output and grade it twice. Because the text being scored is identical both times, any difference comes from the grader.

```python
# grade() is your own grading function
first = grade(saved_output)
second = grade(saved_output)
print("grader varies" if first != second else "same result")
```

A changed result means grader variance is stacked on top of the variance of the model you are testing. A sound eval accepts one of two states: the grader is deterministic, or its variance is known. If yours moves, measure how much and report that figure with the results.